Capping how many spend-limit rows Terraform retrieves takes a single number, and a value of 0, like no value at all, retrieves every row. In the Anthropic Terraform provider's `anthropic_effective_spend_limits` data source, that number is `max_items`. The data source accepts three arguments in total, none of them required: `max_items` (Number), `period` (List of String) and `user_ids` (List of String).

```hcl
data "anthropic_effective_spend_limits" "everything" {
  max_items = 0 # fetches all items
}
```